**There's a line in `messages.py` of the Anthropic Python SDK that I'd like to change, but I honestly can't tell whether a person or the generator wrote it. How can I check?**

Compare the file with the generator's pure output. In anthropic-sdk-python, generated commits carry a `Stainless-Generated-From: <sha>` trailer whose SHA points to output with no custom code. Fetch that commit and diff the file against it:

```sh
git fetch origin <sha>
git diff <sha> -- src/anthropic/resources/messages/messages.py
```

Lines that appear only on your side of the diff are custom code. If the line you want to change is present in the generated commit, the repository's CLAUDE.md says the fix probably belongs in the generator.